**Question:** Our monitoring watches the daily certificate renewal on our Claude Enterprise MCP tunnel. If setup breaks during a CA swap, we'd hear about it by tomorrow, wouldn't we?

**Answer:** You wouldn't. When setup fails during a certificate authority (CA) replacement and you carry on, the failure stays hidden. The proxy keeps serving its current certificate until that certificate expires, and the daily renewal doesn't report the problem until 30 days before that date.

So check the result of the setup run itself; on Docker Compose, the log should end with `init completed successfully`. If it failed, correct the setup error and run setup again before you move to the next step. Once the stored CA is deleted, nothing can renew the server certificate until setup passes.